**System prompt, tools and thinking configuration across calls (Claude API)**

The system prompt, the `tools` array and the `thinking` configuration should match between calls of the same conversation when extended thinking is combined with tools. On Claude Sonnet 5.5, a thinking block is bound to the system prompt, tools and earlier messages, and accounts created on or after August 31, 2026 get a 400 by default when those change. Defining the values once in Python and reusing them keeps the calls consistent:

```python
def send(messages):
    return client.beta.messages.create(
        model="claude-sonnet-5-5",
        max_tokens=16000,
        thinking=thinking,  # same value on every call
        tools=tools,        # same value on every call
        betas=["thinking-binding-controls-2026-08-01"],
        messages=messages,
    )
```